An output ceiling of 100,000 tokens per minute on the Claude API's Start tier, 300,000 on Build and 800,000 on Scale comes paired with input ceilings of 500,000, 1,500,000 and 4,000,000 tokens and request ceilings of 4,000, 10,000 and 13,000 per minute. These numbers belong to the Claude Fable models. They are granted once to Claude Fable 5.2 and once jointly to Claude Fable 5.1 and Claude Fable 5. They should not be used to plan for Claude Mythos 5.2, Mythos 5.1 and Mythos 5, which share a different set.